**Q: Could someone paste a complete custom tool entry for Claude Managed Agents? I learn best from a working shape.**

A custom tool is one that your application executes rather than Anthropic. It goes in the agent's `tools` array:

```json
{
  "tools": [
    {
      "type": "custom",
      "name": "get_weather",
      "description": "Fetch current weather for a city.",
      "input_schema": {
        "type": "object",
        "properties": {
          "city": { "type": "string", "description": "City name" }
        },
        "required": ["city"]
      },
      "permission_policy": { "type": "auto" }
    }
  ]
}
```

`type` is `"custom"`, `name` and `description` identify the tool, and `input_schema` describes its inputs, here one required string called `city`. `permission_policy` sits at the same level as `input_schema`, never inside it. The policy can be `always_allow` (the default), `always_ask` or `auto`; `auto` relies on the name and description, so describe what the tool changes.